**Q: My MCP server wraps every endpoint of the API it sits on, and each tool is carefully implemented. That makes it high quality by Anthropic's standards, right?**

Not by the measure in the MCP Server Evaluation Guide, part of the mcp-builder skill in Anthropic's `anthropics/skills` repository. The guide says a server's quality is not how well or how comprehensively it implements tools. What counts is how well those implementations let an LLM answer realistic and difficult questions when the LLM has no other context and can reach only the MCP server. The implementation parts it names are the input/output schemas, the docstrings and descriptions, and the functionality. Full endpoint coverage matters only as far as it helps an LLM in that position reach correct answers.